**Q: My script pages through Claude's compliance activities and stops when a page comes back with fewer items than I asked for. Is that safe?**

No, it can end the loop early and miss activities. On the Claude Compliance API endpoint `GET /v1/compliance/activities`, a page may contain fewer than `limit` activities even though more results remain, in which case the response still has `has_more` set to `true`.

A short page therefore tells you nothing about whether you have reached the end. Base the stopping condition on `has_more` alone: request the next page whenever it is `true`, regardless of how many activities the current page held, and finish only when a response comes back with `has_more` equal to `false`.